**How to write a branching workflow in a skill**

When a task has branching logic, the workflow patterns reference of the skill-creator skill (in the financial-analysis plugin of Anthropic's anthropics/financial-services GitHub repository) advises using a conditional workflow, which guides Claude through decision points. A decision point is a step where the answer to a question determines which steps come next. The reference demonstrates it with a task that either creates new content or edits existing content:

```markdown
1. Determine the modification type:
   **Creating new content?** → Follow "Creation workflow" below
   **Editing existing content?** → Follow "Editing workflow" below

2. Creation workflow: [steps]
3. Editing workflow: [steps]
```

To follow this shape, make the first numbered step the decision itself. In the example, that step determines the modification type.

Next, write each possible case as a short question in bold, followed by an arrow and the name of the workflow it leads to. "Creating new content?" points to the "Creation workflow", and "Editing existing content?" points to the "Editing workflow".

Finally, list each branch below as its own numbered item. Item 2 holds the creation steps and item 3 holds the editing steps. The `[steps]` placeholders mark where those steps are written.

A task that does not fork calls for the reference's other pattern, the sequential workflow. There a complex task is split into clear steps taken in order, often with an overview placed towards the beginning of SKILL.md.